A property-management software company runs all of its landlords' Claude requests in one Azure subscription on Microsoft Foundry. Only some landlords qualify for zero data retention (ZDR), and the developer intends to sort them out a few weeks after the agreement is signed.

That order is risky. On Microsoft Foundry, Amazon Bedrock and Claude Models on Google Cloud (Google managed), ZDR can cover the whole subscription, account or project. It can also turn on at any time after the Platform Zero Data Retention terms are accepted, so it could reach customers who aren't eligible.

If ineligible customers already use the covered models there, their traffic should move before the company accepts. If the terms were already accepted, it should move right away. For a model with a later date from Anthropic, that model's traffic can move by that date instead.